An internal tools engineer at a retailer is asked by the merchandising team whether an AI assistant could work with the history of their inventory workbooks. Before answering, she wants the exact names of the operations involved. Rockhopper MCP, listed in the Claude marketplace, connects governed spreadsheets, presentations and documents to an AI assistant, and its tool list includes five for versions and change history:

- `create_version`
- `get_file_versions`
- `get_cell_history`
- `get_unattributed_changes`
- `discard_changes`

These sit alongside Rockhopper's statement that users can see what changed between versions down to the cell. She can also tell the team that Rockhopper does not edit cell data or formulas directly.